A bicycle repair shop has a voice agent ready to answer customer questions, but nobody can reach it yet because it has no line of its own. The manager asks whether he must set up telephony somewhere else first.

Through the Speko plugin, Claude can buy a phone number so that an agent takes inbound calls, meaning calls that customers place to the shop. There is one condition in Speko's listing: the purchase comes after a short business declaration. The manager connects Speko to Claude, asks it to buy a number for the agent, and completes the declaration when it comes up. Once the number is bought, the agent answers the calls that come in on it.